**Saving a 300 DPI PNG and confirming it**

A 300 DPI PNG with a white background and a tight bounding box is what the example chart code in Anthropic's initiating-coverage skill writes to disk. The layout is tightened before saving, the figure is closed afterward, and a printed line beginning "✓ Created:" names the file. This closing sequence appears in the Task 4 functions for chart 03 (revenue by product), chart 04 (revenue by geography) and chart 28 (discounted cash flow sensitivity), within the equity-research plugin of the `anthropics/financial-services` repository.

```python
plt.tight_layout()
plt.savefig('chart_28_dcf_sensitivity_heatmap.png',
            dpi=300, bbox_inches='tight', facecolor='white')
plt.close()
print("✓ Created: chart_28_dcf_sensitivity_heatmap.png")
```